Claude for Outlook, the Claude add-in for the Outlook inbox and calendar, runs on three kinds of client. The first is Outlook on the web. The second is Outlook on Windows, in both its new and classic forms, with a Microsoft 365 subscription. The third is Outlook on Mac, which needs a Microsoft 365 subscription and macOS 13.3 or later. On earlier versions of macOS, use Outlook on the web in a current browser.